# Runbook entry: output runs out before the job is finished

**What you see.** A Claude Messages API request at a high effort level (`output_config.effort`, the setting for how many tokens the model spends) uses up its output allowance without delivering a complete answer.

**Why it happens.** `max_tokens` limits all output, and thinking is part of that output. The field is spelled `maxTokens` in the Java and PHP SDKs and `MaxTokens` in the C# and Go SDKs.

**Find your model and apply its fix.**

1. **Claude Sonnet 5.6.** The model can reach the limit before it answers, most of all at `max` effort. Choose a lower effort level, or raise `max_tokens`, which goes up to 128,000 tokens. Stream the response when the limit is large.
2. **Claude Haiku 5.5.** Thinking runs by default and takes a share of the limit, so leave room for it. A lower effort level produces less thinking. At `high` effort or below you can also turn it off with `thinking: {"type": "disabled"}`; at `xhigh` or `max` that value returns a 400 error.
3. **Claude Fable 5.** Set a large limit at `high` and `xhigh`. It is a hard cap on thinking and response text combined.
4. **Claude Fable 5.1.** The same hard cap applies, and the limit should be large at `high` and every level above it. Since `high` is the default, this includes requests that never set effort.
5. **Claude Opus 5 or Claude Opus 4.8.** At `xhigh` or `max`, the model needs room to think and to act across subagents and tool calls. Begin at 64k tokens and tune from there.

A request body for case 5:

```json
{
  "model": "claude-opus-4-8",
  "max_tokens": 64000,
  "messages": [{"role": "user", "content": "Find and fix the failing build step."}],
  "output_config": {"effort": "xhigh"}
}
```